Six months after setting up a nightly Claude job for her bakery's ordering site, a freelance developer can't remember what she told it to do, which repository it clones, or whether anything besides the clock can start it. Her own notes are long gone.

The job is a Claude Code cloud scheduled task, formerly called a routine: a saved prompt, repositories, and connectors that run automatically in the cloud. She goes to claude.ai/code/routines and clicks the task in the list to open its detail page. That page shows the task's repositories, connectors, prompt, schedule, API tokens, GitHub triggers, and a list of past runs. The prompt answers her first question, the repositories answer the second, and the API tokens and GitHub triggers show what else can start it. Cloud scheduled tasks are in research preview on Pro, Max, Ultra, Team, and Enterprise plans.